A contractor finished his engagement with an architecture firm on Friday. Oksana, the firm's systems administrator, wants her Go offboarding job to pull the roster of people in the Anthropic organization and take him off it. She typed `Delete` out of habit and could not find it.

For organization users, the Anthropic Go SDK names that method `Remove`. `client.Organization.Users.Remove` takes the user ID, calls DELETE /v1/organizations/users/{user_id}, and returns `*anthropic.OrganizationUserRemoveResponse`. The roster comes from `client.Organization.Users.List`, which takes an `anthropic.OrganizationUserListParams` query, calls GET /v1/organizations/users, and returns `*pagination.Page[anthropic.OrganizationUser]`.

```go
page, err := client.Organization.Users.List(ctx, anthropic.OrganizationUserListParams{})
if err != nil {
	return err
}
// locate the contractor in page, then:
removed, err := client.Organization.Users.Remove(ctx, userID)
```